**Text chunking in a RAG pipeline**

Text chunking is the step that breaks source documents into smaller pieces for a RAG (Retrieval Augmented Generation) pipeline, where retrieved pieces are placed into the prompt. The Claude Academy course "Claude with Amazon Bedrock" ranks it among the most critical steps of the build, since the way documents are divided directly affects the quality of the entire system. A poor strategy can push irrelevant context into prompts and lead to completely wrong answers. Good chunks keep semantic coherence and give useful context when they are retrieved.